A proteomics analyst taught the standalone Claude Science app her group's routines through custom skills and Specialists. Her Enterprise admin blocks custom skills in Claude, so neither will come over. With app access still active, which these steps require, she can save them.

For each custom skill, she opens **Settings > Skills**, selects it, and chooses **Download skill** from its menu. Skills marked **Draft** can't be downloaded. She copies their folders instead, from the **skills** folder inside her **orgs** folder (`~/.claude-science/orgs` on her Mac, unless she chose another data location).

Specialists are saved by copying. She opens **Settings > Specialists**, selects one, copies its **Instructions**, and notes its description, skills, and connectors, then repeats this for every Specialist.